Dmitri's script watches a Claude agent finish its work and then shuts everything down on the next line. Now and then the shutdown fails with a 400, even though the agent had just reported that it was idle.

This is a known race in Claude Managed Agents. After an event stream yields `session.status_idle`, the `status` field on the session record can briefly still read `running`, and archiving the session (marking it finished) at that moment returns a 400. The cleanup pattern in the Python SDK waits first, then archives the session, the environment and the agent:

```python
from utilities import wait_for_idle_status

wait_for_idle_status(client, session.id)
client.beta.sessions.archive(session.id)
client.beta.environments.archive(env.id)
client.beta.agents.archive(agent.id)
```

`wait_for_idle_status` is a helper from `utilities.py` in the Claude Cookbook. It polls `sessions.retrieve` until the status field settles, and any code that streams and then archives right away needs that wait.